A command sandboxed on Windows by Anthropic Sandbox Runtime (srt) starts from a fresh environment rather than a copy of the caller's. Only the generated proxy variables and the `PATH` of the broker, the first hop in srt's two-hop launch, are laid over it. Its profile is isolated too: the home directory (`%USERPROFILE%`), the temporary directory (`%TEMP%`) and the current-user registry hive (`HKCU`) are inherited from the account the command runs as, `srt-sandbox`. Windows support in srt is alpha.